**Practice problems: budgets and limits for workflow runs**

These problems cover dynamic workflows (beta) on a self-hosted Claude Managed Agents server. A workflow run is the background execution of a script that an agent wrote to start many agents.

**Problem 1.** A client wants a $5 session budget. What amount does it send, and why set one at all?

*Answer.* It sends "500", since the amount is in cents. By default a single run may start 1,000 agents and continue for about a day, so each session whose agent has workflows should carry a budget.

**Problem 2.** The session reaches that budget while many agents are in the middle of model requests. Does spending stop at exactly $5?

*Answer.* It does not. Every running agent completes the model request that it is making. With a small budget, the total can come to several times the budget.

**Problem 3.** Which settings shrink that overrun?

*Answer.* The overrun comes from agents that are working at the moment the budget is reached, so fewer agents should work at once. Lower `workflows.max_live_threads_per_run`, which applies to each new run, and `workflows.max_live_threads`, which covers all of a session's runs.

**Problem 4.** An operator wants each run to be smaller overall. Which setting fits?

*Answer.* `workflows.max_agents_per_run` is the number of agents that each new run can start, and lowering it gives smaller runs.

**Problem 5.** The operator edited these values in the settings file and saved it. What remains?

*Answer.* The change still has to be applied.